The technical cofounder of a warehouse inventory startup wants something that reads the whole repository, finds weaknesses and proposes fixes she can approve. She is writing the pre-launch checklist and wonders what she can depend on.

Claude Code Security scans codebases for security vulnerabilities and suggests targeted patches for human review. Anthropic's Founder's Playbook presents it as going further than a first-pass review by Claude, and says it surfaces issues that traditional methods often miss. The patches are suggestions, so a person on her team still reviews them. One condition affects her checklist: Claude Code Security was a limited beta release when the Playbook was published. The guide therefore tells founders to check current availability before building it into their workflow, and she should confirm that before listing a scan as a step.